Sergeant Alvarez supports email for a unit whose Microsoft 365 tenant is in the DoD cloud. A contact at a GCC High organization told him that the Claude add-in works out the right cloud by itself, so he considered leaving that setting out of his file.

For Claude for Outlook, that shortcut does not apply to DoD. The add-in detects a cloud from the authority host that Outlook reports at sign-in, and DoD tenants share an authority host with GCC High. `graph_cloud=us-gov-dod` is therefore always required.

Alvarez also registers his own Microsoft Entra application, because Anthropic's multi-tenant application exists only in the global cloud. In the add-in's manifest, every URL that starts with `https://pivot.claude.ai/?m=` then ends with:

```
&amp;graph_client_id=YOUR_CLIENT_ID&amp;graph_cloud=us-gov-dod
```

`YOUR_CLIENT_ID` comes from his application's Overview page in the Entra admin center.